`claude_meetings_trusted_guests_enabled` is the update type that the Claude Compliance API uses when the Claude Meetings setting that allows trusted guests is changed. A trusted guest is a person from outside the organization whom a member trusts. The update is an entry in the `updates` array of a `ClaudeOrganizationSettingsUpdated` activity returned by `GET /v1/compliance/activities`, and its optional `current_value` and `previous_value` are each a boolean or null.

```json
{
  "type": "claude_meetings_trusted_guests_enabled",
  "current_value": true,
  "previous_value": false
}
```